**Printing "Read the contracts" when a stage begins**

To print a stage title such as "Read the contracts" during a Claude Managed Agents (beta) workflow run, save the `phases` list from `workflow_run.created`, because the phase events omit names. Find the entry whose `id` equals the event's `workflow_run_phase_id` (`WorkflowRunPhaseID` in C# and Go, `workflowRunPhaseID` in PHP, `workflowRunPhaseId` in Java). To know which `workflow_run.phase_started` a `workflow_run.phase_ended` closes, compare the start event's `id` with `phase_started_id` (`PhaseStartedID` in C# and Go, `phaseStartedID` in PHP, `phaseStartedId` in Java).